**Q: I heard `agentpolicy stop` sometimes deletes a sandbox outright instead of stopping it. Is that true?**

True, in one case. The kill switch of the openshell-policy reference in anthropics/claude-quickstarts normally replaces a covered running sandbox's network rules with none and stops it. If the agent inside has killed the sandbox's main process, however, the sandbox is deleted instead. The reason is a behavior of NVIDIA OpenShell 0.1.2: asked to stop a sandbox in that state, it reports success and leaves the sandbox running. Since a stop is meant to end the worker and every tool it runs, `agentpolicy stop` uses deletion for such a sandbox.